Priya runs operations at a logistics firm, and her chief executive has asked for a single recap that everyone, from drivers to accountants, can read to learn what happened lately. She wonders whether Claude has written instructions for that kind of piece.

Anthropic's anthropics/skills repository on GitHub has them. A skill is a folder of instructions, scripts and resources that Claude loads dynamically for a specialized task, and the internal-comms skill includes a company newsletter guide at `skills/internal-comms/examples/company-newsletter.md`. The guide tells Claude how to write a company-wide newsletter update, meaning a summary of a company's past week or month.

Its stated audience is the entire company, which matches Priya's request. The period can be either a week or a month, so the guide covers both a weekly recap and a monthly one.